**Q: Is there a way to stop one team's organization from burning through our shared Claude for Government credit? A monthly limit, maybe?**

Use a spend cap, but note that the windows are shorter than a month. In Claude for Government, a spend cap limits how much one organization can spend from its billing account, the funding pool of credit it is linked to, within a 5-hour window or a 7-day window. A tenant administrator can set a dollar amount for either window or for both on the Billing page.

Once the organization reaches a cap, its usage is refused until that window resets. Caps count usage on self-managed seat tiers only, since usage on Anthropic-managed seat tiers is covered by the seat price.